The self-hosted runner for Claude Code changed how git behaves inside its lifecycle hooks in version 2.1.280. Git run in those hooks now ignores hook folders and programs that are named in the runner's shared git files. The release also set a condition on two kinds of remote: local-path remotes and `git://` remotes there need `GIT_ALLOW_PROTOCOL`.